**My alert fires on `error.type = tool_error` for Claude tool spans. That catches every failed tool use, right?**

It misses some. On Claude's OpenTelemetry tool spans, `tool_error` is the value when the tool's code raises an error or the tool returns an error result. Spans from the Claude API can report other values:

- On the Messages API, a server tool's error result gives its `error_code` instead, for example `max_uses_exceeded`.
- On Managed Agents, a failed connection to the MCP server gives `mcp_authentication_failed_error` when authentication failed, and `mcp_connection_failed_error` otherwise.
- If the request itself failed during the tool use, the span has the request's error type.

To catch all failures, alert whenever a tool span has an `error.type`, then break the results down by value.